**I type `claude --chrome` every single morning because I use the browser so much. Is there a way to make Claude Code remember that?**

There is. Add the global config key `claudeInChromeDefaultEnabled` to `~/.claude.json`:

```json
{
  "claudeInChromeDefaultEnabled": true
}
```

With it set to `true`, Claude Code turns on Chrome integration whenever an interactive CLI session starts, just as it does when you pass `--chrome`, so you can drop the flag.

You needed the flag until now because the key is unset by default. In that state Chrome integration is off, and Claude Code can still offer to set it up. Putting the key in `settings.json` has no effect, since Claude Code ignores it there.